Moving from the Start tier to Build on the Claude API lifts one family of per-minute maximums from 4,000 requests, 2,000,000 input tokens and 400,000 output tokens to 10,000 requests, 5,000,000 input tokens and 1,000,000 output tokens. Scale goes on to 13,000 requests, 10,000,000 input tokens and 2,000,000 output tokens. Three separate limit sets follow this progression. Claude Haiku 5.5 has one to itself, Claude Sonnet 5.6 shares one with Claude Sonnet 5.5, and Claude Opus 5.6 shares one with Claude Opus 5.5.